Claude Code saves settings in three places, and each has its own file. `~/.claude/settings.json` holds one developer's personal choices, `.claude/settings.json` is a team's file committed to the repository, and `managed-settings.json` belongs to an organization. The Claude Code documentation offers an example file for each of the three. Those examples show a plausible shape for that kind of reader, so you can copy the keys you want and change the values. None of them is a recommended baseline.